**Self-Test: The Managed Agents Memory Store API**

These exercises cover memory stores in Claude Managed Agents, a public beta feature that keeps text documents across sessions. Answers follow each prompt.

**1. Write the Python SDK call that creates a store named "User Preferences", and say what its ID looks like.**

```python
store = client.beta.memory_stores.create(
    name="User Preferences",
    description="Per-user preferences and project context.",
)
```

`store.id` carries the prefix `memstore_`.

**2. Name the same method in TypeScript and in Go.**

TypeScript uses `client.beta.memoryStores.create({...})`, and Go uses `client.Beta.MemoryStores.New(ctx, ...)`.

**3. A colleague runs the code from exercise 1 and finds that `client.beta.memory_stores` does not exist. What should they do?**

They should upgrade to the latest SDK release.

**4. Besides creation, which operations does a store support?**

There are five: `retrieve`, `update`, `list`, `delete` and `archive`.

**5. Which filters would you pass to `list` to cover a creation-time window and include archived stores?**

`created_at_gte` sets the lower bound, `created_at_lte` sets the upper bound, and `include_archived` brings in archived stores.

**6. You attach the store by adding it to a session's `resources[]`. Which beta header does that request use?**

It uses `managed-agents-2026-04-01`. Attachment is a session call even though it references a store. The memory store header, `agent-memory-2026-07-22`, belongs to the `client.beta.memory_stores.*` calls, where the SDK sets it automatically and where sending both headers returns a 400.